Saying yes to a Claude Enterprise member who asked for a higher spend limit means choosing the figure as well, while saying no calls for the same request ID and no figure. For a new cap of $750.00 in USD, the admin passes `"75000"`. In the Python SDK for the Spend Limits API, request `slir_01AbCdEfGhIjKlMnOpQrSt` is resolved with one of two methods, `approve` or `deny`:

```python
client = anthropic.Anthropic()

# Approve with the new cap
client.beta.organization.spend_limits.increase_requests.approve(
    "slir_01AbCdEfGhIjKlMnOpQrSt", amount="75000", suppress_notification=True
)

# Or deny instead
client.beta.organization.spend_limits.increase_requests.deny(
    "slir_01AbCdEfGhIjKlMnOpQrSt", suppress_notification=True
)
```